The general Claude Managed Agents guides describe the Claude API. Claude Managed Agents on Amazon Bedrock, which is in beta, behaves differently in places, so those instructions don't always carry over unchanged. On Bedrock, for example, there is no environments API, no Skills API and no Files API. Check the Bedrock differences before following a general guide.